Fixing early stopping on Claude Fable 5 takes a short reply: "continue" or "go ahead and do it end to end". Early stopping is the rare case, deep into a long session, in which the model closes its turn with a statement of intent such as "I'll now run X" but issues no matching tool call, or asks permission despite having enough to proceed. Pair the reply with a checkpoint instruction, meaning prompt text that defines when pausing is appropriate. Autonomous pipelines should also carry a system reminder.